**Q: I heard Anthropic shipped something in September 2026 about changing tools in the middle of a conversation. What was it?**

On September 22, 2026, Anthropic announced a beta feature on the Claude API that lets a mid-conversation system message carry a tool's full definition. A mid-conversation system message is a system message placed partway through a conversation. Because the definition travels in that message, a developer can change a tool's definition during the conversation and keep the prompt cache, meaning the content already cached stays valid. Anthropic's changelog titled the entry "Change a tool's definition mid-conversation and keep your cache." The feature was released in beta and uses the `inline-tools-2026-09-15` header.